Which preview flag unlocks PDF output? The developer of a sheet-music shop's catalog generator has spent an afternoon hunting for one, and has left an empty placeholder for it in the request wrapper.

There is no flag to find. Agent Skills, the bundles of instructions and files that Claude loads for tasks such as producing a PDF, need no beta header on the Claude Messages API. In Python the call is the ordinary `client.messages.create(...)`:

```python
response = client.messages.create(
    model="claude-opus-5-6", max_tokens=16000,
    container={"skills": [{"type": "anthropic", "skill_id": "pdf", "version": "latest"}]},
    tools=[{"type": "code_execution_20260521", "name": "code_execution"}],
    messages=[{"role": "user", "content": "Make a two-page PDF catalog of new arrivals"}],
)
```

Looking up what is on offer works the same way: `GET /v1/skills` lists the available skills, also without a beta header. The placeholder can be deleted, while `container` and the code execution tool stay on each request.